A resumed hill-climbing session could quietly go back to raising the eval score even though the user had asked for something else, such as a cheaper Claude-powered app. Writing the objective down prevents that drift. For a climb that lowers `cost_usd` and holds `accuracy`, the record looks like this:

```json
"goal": {"target": "cost_usd", "direction": "lower", "hold": ["accuracy"]}
```

It is saved under `goal` in the loop's state file, `_state.json`.